Group mappings are an option in a single sign-on (SSO) setup for Claude and Claude Console. When enabled, they control two things about provisioning: which users are provisioned to which organizations under the parent organization, and which roles those users receive. The parent organization is the entity that stores SSO settings and can have several Claude or Console organizations linked to it.